**Q: We're wiring up the shopping agent from anthropics/commerce-agents and I can't find where it charges the card. Surely the backend has a method that places the order?**

It has none, by design of the interface. `StorefrontBackend`, the abstract class in `shopping_agent/backend.py` that connects the shopping agent to a store's systems, contains no method that places an order or moves money. What it has is `checkout_handoff`, which names where payment happens. That can be a hosted checkout URL, or one URL per seller. The host then renders it. `checkout_handoff` is one of three methods with a default implementation, alongside `get_account_context` and `get_disclosure`.